"It won't compile," says Tomasz, a junior engineer at a consulting firm. He was asked to report on activity in the firm's chat projects, guessed that the method sat directly under `Analytics` as `Projects`, and got an error from the Go compiler.

In the Anthropic Go SDK, chat project analytics are nested two levels deeper, under `Apps` and then `Chat`. The full call is `client.Organization.Analytics.Apps.Chat.Projects.List`, and the nesting mirrors its endpoint, GET `/v1/organizations/analytics/apps/chat/projects`. Its params type repeats the same chain: `anthropic.OrganizationAnalyticsAppChatProjectListParams`. The item type is shorter, since the method returns a `*pagination.PageCursor[anthropic.AnalyticsProjectActivity]` and an `error`.

```go
// query is an anthropic.OrganizationAnalyticsAppChatProjectListParams
page, err := client.Organization.Analytics.Apps.Chat.Projects.List(ctx, query)
if err != nil {
	return err
}
```